**SOX and controls documentation in Claude Cowork**

SOX and controls documentation is a Claude Cowork use case for finance teams, estimated to take about 10 minutes. Working from the walkthrough notes for a process, Claude drafts three deliverables: a process narrative, a risk and control matrix (RCM) that maps each risk to its control, owner and frequency, and a flowchart of the process. An order-to-cash process is one example of what can be documented this way.